Developers budgeting for quicker responses from Claude Opus 5 should plan on $10 / $50 and on calling the first-party Claude API, where the option is a research preview and not a generally available feature for this model. Messages API requests have to send the beta `fast-mode-2026-02-01`. The option in question is fast mode.